A status line such as "grading in progress" is about as much as a Claude Managed Agents (beta) interface can show mid-evaluation. The grader that scores an outcome (a task with a rubric) keeps its reasoning hidden: a client sees that it is working, not what it thinks. The verdict and its `explanation` come later, on `span.outcome_evaluation_end`. Until then, the sign of activity is a heartbeat tagged with the `outcome_id`, named `span.outcome_evaluation_ongoing`.